**Prompt-free Claude Desktop updates for standard Mac accounts**

Standard users on a Mac can receive automatic Claude Desktop updates without entering an administrator's name and password, depending on how the app was installed. The prompt can still appear on a Mac shared by several people, and on a Mac configured by a bootstrap server or the admin console before the app has fetched that configuration for the user. Outside those cases, a third-party (3P) deployment gets prompt-free updates by installing the `.pkg` of Claude Desktop 7.37095.0 or later.